One million input tokens plus one million output tokens cost $30 at the base rates of Claude Opus 4.5 ($5 and $25). The same token counts cost $24 at $4 and $20, on a model that also has five times the context window (1M tokens instead of 200K), twice the synchronous Messages API output limit (128K instead of 64K), and a reliable knowledge cutoff of October 2026 instead of May 2025. That model is Claude Opus 5.6, the recommended migration target.